Customers of a home-renovation estimator wait while an agent looks up lumber prices, permit fees and contractor availability. The product manager wants them to read what the agent is doing at each stage, without a view of how it weighs options.

On Claude Opus 5.6 (`claude-opus-5-6`), the `"updates"` value of the `display` field in `thinking` fits. It returns a summary of each progress update, which is any text between tool calls longer than a sentence or two, and it keeps reasoning hidden. By default, `thinking` blocks are empty and show neither.

The value is in beta, so the Messages API request needs the `thinking-display-updates-2026-08-18` beta header. In Python, the setting looks like this:

```python
thinking = {
    "type": "adaptive",
    "display": "updates",
}
```

The summaries are for display only, since they aren't the model's original wording.